Rate limits for the Claude Messages API were updated on November 20, 2024. Before that date, the API applied one tokens per minute rate limit. Anthropic replaced it with two separate limits, one for input tokens per minute and another for output tokens per minute.